A data engineer's nightly script parses the results of `claude -p`, and it began choking on an unexpected first line: "Corporate sandbox ready". The same greeting has turned up as the stated cause of a crashed session.

The greeting comes from the company's launcher, the script configured in `CLAUDE_CODE_PROCESS_WRAPPER` (Claude Code v2.1.208 or later, ignored on Windows). A launcher must not write to the terminal or to standard output before Claude Code starts, for two reasons. If a session dies before it initializes, Claude Code reports whatever was printed ahead of the `exec` as the crash cause, which hides the real problem. Text sent to standard output also flows to any program reading Claude Code's output, including her parser.

The fix is to remove the banner so the script stays silent until `exec "$@"`.